**`@beta_tool` decorator (Anthropic Python SDK)**

`@beta_tool` turns an ordinary Python function into a runnable tool for the tool runner, the beta SDK helper (`client.beta.messages.tool_runner()`) that executes Claude's tool-use loop. The decorator derives the tool's input schema from the function's signature, so the developer writes no `input_schema` JSON by hand. It is imported from the top-level `anthropic` package.

```python
import json

from anthropic import beta_tool


@beta_tool
def list_calendar_events(date: str) -> str:
    """List all calendar events on a given date.

    Args:
        date: Date in YYYY-MM-DD format.
    """
    return json.dumps(
        {"events": [{"title": "Existing meeting", "start": "14:00", "end": "15:00"}]}
    )
```